Training hours already take most of a student pilot's budget, and he does not want another subscription or another login just to look up airfields while studying. Before trying a flight planning plugin with Claude, he wants to know what it costs and whether he must register with the service. For Airfield Directory, the Claude marketplace listing answers in one line: "Free, public, no account needed." By that statement, the plugin carries no charge, it is open to the public, and there is no Airfield Directory account to create. The student can select Add to Claude on the listing page to get its airfield search, live METAR/TAF weather reports and forecasts, fee comparisons and community pilot reports.